A museum's digitization script asks Claude for boxes around captions on scanned posters, then crops them. Now and then, for a caption touching the border, the crop reaches past the edge of the scan.

A returned point can fall slightly outside the image, and rescaling carries that overshoot onto the original. The remedy with coordinates from the Claude API is clamping, which means limiting each value to the valid range. Clamp against the resized image's dimensions, the size Claude processed, and do so before rescaling. The mapped point then cannot land outside the original poster. In Python:

```python
# resized_w, resized_h: dimensions of the image Claude processed
x = min(max(x, 0), resized_w)
y = min(max(y, 0), resized_h)
orig_x = x / resized_w * original_width
orig_y = y / resized_h * original_height
```